**Fifteen thousand spec sheets, two ways to process them**

An auto parts distributor wants Claude to perform one routine on each of fifteen thousand spec sheets: read the sheet, look up the matching part, and write a fitment summary. The developer's instinct is a loop that sends requests one sheet after another, and she wonders whether Claude Platform has another route.

It has two. A large job that repeats the same step across many items can be built on the Messages API, as she planned. Claude Managed Agents is the alternative way to build it.

Before switching, she weighs two trade-offs. Managed Agents is in beta. It also needs the material brought to it: the files must be uploaded, or a GitHub repository must be mounted. Sheets already kept in a GitHub repository fit the mounting route, while sheets on a shared drive would need uploading.